**Odd one: my MCP TypeScript SDK v2 server starts under `tsx`, but `registerTool` won't type-check and my `.describe()` text is missing from the tool schemas. What's going on?**

Check your Zod version, because these symptoms match a release older than 4.2.0. The SDK v2 guide in the mcp-builder skill of Anthropic's anthropics/skills repository says to keep `zod` at `^4.2.0` or later. Version 2 of the SDK does not support Zod 3, and schemas from Zod 4.0–4.1 fail to type-check in `registerTool`. Such a server can still run under `tsx`, since `tsx` skips type-checking. When it does, the SDK logs a fallback warning, and with Zod releases before 4.1.13 it drops `.describe()` text from the schemas it advertises. Set `"zod": "^4.2.0"` in package.json.